Gareth administers developer tools at a publishing company. A ticket arrives from an engineer whose skills-directory plugin does not load in Claude Code, and the engineer has already checked the files twice for mistakes. The pasted message contains this text:

```
won't load as a plugin because your organization's managed settings set "strictPluginOnlyCustomization"
```

The message points to policy, so rechecking the plugin's files is the wrong place to look. `strictPluginOnlyCustomization` is a setting in the organization's managed settings, and it can block skills-directory plugins in Claude Code. When it does, Claude Code names the setting in the message.

Gareth looks at the company's managed settings, confirms that `strictPluginOnlyCustomization` is set, and replies that the organization's own setting is what keeps the skills-directory plugin from loading.